`anthropic-efs-ingest`, or any similar fixed role name, tells you how to handle a repair in Enterprise Frontier Safeguards (EFS, in beta). When the IAM roles of a customer-owned Amazon S3 bucket have fixed names and Anthropic's access breaks, restore that same setup. Use the file you deployed as your reference. Don't move the bucket's roles to a different setup file as part of the fix.